**I've looked all over the User events tab for an Unlink button for a Claude user. Where is it hiding?**

It's on the other tab. In the Claude Console, **Unlink** is in the menu of the connection's row on your app's **Overview** tab, and you have to confirm it.

**User events** is where you identify the right row. Find the user's `sub` there, copy their most recent **Connection ID**, and match it on **Overview**. That row is their sign-in connection, the lasting link between your app and their Claude account. If you can't find the ID, ask the user to unlink your app on claude.ai.

Check the ID before confirming, because an unlink can't be undone. Signing in with Claude is a Beta Service.